Someone tracing what happened during one user turn in Claude for Excel, PowerPoint, Word, or Outlook finds the prompt, the model calls, the tool executions, and any context compaction grouped in a single tree of spans. An uploaded file is not part of that tree, since the add-in gives each file a separate span. Claude for M365 emits this trace data for every turn once the organization, on Claude Enterprise or a direct-provider deployment, has configured a custom OpenTelemetry collector.